What a company sells, the personas it sells to, the proof it offers and the competitors it faces can be gathered into one reusable document, called an outreach positioning brief. When a user of the Lusha plugin asks Claude to build such a brief, or to review or update one, the component meant for the job is `outreach-research`.